The `content` property of a message object holds Claude's reply in the Anthropic SDK for PHP. That object is the return value of `$client->messages->create()`, called on an `Anthropic\Client`. PHP's `var_dump()` function is a quick way to inspect what the property contains:

```php
use Anthropic\Messages\Model;

$message = $client->messages->create(
  maxTokens: 1024,
  messages: [['role' => 'user', 'content' => 'Hello, Claude']],
  model: Model::CLAUDE_OPUS_5_6,
);

var_dump($message->content);
```

It is accessed with arrow syntax, as `$message->content`.